**Resuming paused JWKS polling**

Repeated fetch failures lead Anthropic's JWKS (JSON Web Key Set) poller to pause polling for a federation issuer. After the upstream JWKS endpoint has been fixed, a POST to the issuer update endpoint carrying `jwks_polling_disabled: false` turns polling back on. A Console session is needed when the issuer backs a rule with any scope besides `workspace:developer` or `workspace:inference`, because an OAuth caller cannot send the field then. In the Anthropic Terraform provider, the pause shows up as a set `jwks_polling_disabled_at` in the `anthropic_federation_issuers` data source.